A language-tutoring app opens a session as soon as a visitor lands on the page. After the student signs in, the developer plans to connect that student's stored memory to the session already running.

That order of steps does not work in Claude Managed Agents (beta). A memory store is attached as a resource of type `memory_store`, and this type attaches at session-create time only. AddResource, the endpoint that attaches resources to an existing session, handles `file` and `github_repository` and cannot add a `memory_store` later.

```
POST /v1/sessions                          # CreateSession: attach memory_store here
POST /v1/sessions/{session_id}/resources   # AddResource: file, github_repository
```

The app should therefore identify the student first and attach the memory store when it creates the session, using `client.beta.sessions.create` in Python or TypeScript. Both session endpoints use the header `anthropic-beta: managed-agents-2026-04-01`, which the SDK adds automatically.